**`canUseTool` after auto mode falls back to `default`**

`canUseTool` is the callback a Claude Agent SDK application provides to handle tool calls that still need approval. Once a session leaves auto mode (`auto`) for `default` mode because `set_model()`, `setModel()` or `applyFlagSettings()` selected a model auto mode doesn't support, any call that needs approval and matches no allow rule goes to this callback. The switch to `default` behind this behavior requires Claude Code v2.1.299 or later.